**Do human and system actors map to the same OCSF attributes in Security posture events?**

They don't. The Claude Compliance API mapping to the Open Cybersecurity Schema Framework (OCSF) 1.6.0 branches on the actor's type. Four fields apply to a `user_actor` only: `actor.user_id` goes to `actor.user.uid`, `actor.email_address` to `actor.user.email_addr`, `actor.ip_address` to `src_endpoint.ip`, and `actor.user_agent` to `http_request.user_agent`. One field applies to a `system_actor` only: `actor.service` goes to `actor.app_name`, an attribute that OCSF 1.9.0 deprecates in favor of `actor.application`. A mapped `user_actor` looks like this, with sample values:

```json
{
  "actor": {
    "user": {
      "uid": "user_01TuVwXyZaBcDeFgH2JkLmN4",
      "email_addr": "admin@example.com"
    }
  },
  "src_endpoint": { "ip": "192.0.2.34" },
  "http_request": { "user_agent": "ExampleBrowser/1.0" }
}
```